**Body-only delivery in Agent Skills activation tools**

Body-only delivery means that an activated Agent Skill reaches the model as markdown instructions alone, with the YAML frontmatter of `SKILL.md` removed. The harness, the agent software around the model, first extracts `name` and `description` during discovery, the step at session startup that finds available skills. It then parses and strips the frontmatter before returning the content. Among existing implementations that have a dedicated activation tool (a tool that takes a skill name and returns its content), most take this approach.